**Reviewing the edits from a single prompt in Claude Code**

When several prompts have each led Claude to change files, you can look at one prompt's edits apart from the rest. Run `/diff` in Claude Code's classic renderer to open the diff dialog, then choose a numbered label such as `T1` or `T2`. Each label is a turn view, and only prompts that resulted in file edits get one. The entry named `Current` takes you back to the working tree, which is also the only view showing changes Claude made with shell commands. These choices live in the `source` picker, shown above the file list once Claude has edited something.